A field-survey company processes long geology reports with Claude from a site office where the internet link cuts out several times a day. The developer's script holds a connection open for each report, and a dropout can leave it with no response.

The Message Batches API fits this setting. With it, the application polls for results, meaning that it checks back to see whether they are available. It does not require an uninterrupted network connection while the work runs, which helps manage the risk of network issues on long Claude requests.

Networks differ in reliability, and some drop idle connections after a variable period of time. For long-running requests, especially those over 10 minutes, the Message Batches API is one of two options to consider, alongside the streaming Messages API. The developer moves the report jobs to batches and has the script poll for their results.